**PHP: `$runner->runUntilDone()`**

`runUntilDone()` gives PHP code the final message of a tool runner, the beta helper in Anthropic's SDK that executes tools for Claude and returns their results automatically. It replaces a `foreach` over the runner when the in-between messages aren't needed. In this example, `$getWeather` and `$calculateSum` are `BetaRunnableTool` objects, each pairing a JSON schema definition with a closure.

```php
$client = new Client();
// ...
$runner = $client->beta->messages->toolRunner(
    maxTokens: 1024,
    messages: [
        ['role' => 'user', 'content' => "How's the weather in Dublin? And what's 33 + 12?"],
    ],
    model: Model::CLAUDE_OPUS_5_6,
    tools: [$getWeather, $calculateSum],
);

$finalMessage = $runner->runUntilDone();
```